Phase 2 of the roadmap in Anthropic's financial services guide to building autonomous AI agents is called "Expand strategically." Among its recommendations is connecting agents to more systems, namely market data feeds, CRM systems and risk databases; the guide says each integration multiplies an agent's value. It also advises building an AI team that combines technologists with business experts, on the grounds that the best agents come from teams that deeply understand both domains.